The text of a new regulation lands in a general counsel's inbox, and she wants to know two things: where the company's policy falls short of it, and who should fix each shortfall by when.

Anthropic's claude-for-legal repository includes the privacy-legal plugin for in-house privacy counsel, and one of its commands does this comparison:

```
/privacy-legal:reg-gap-analysis
```

The command diffs the new regulation against the team's policy, meaning it compares the two and identifies the differences. It produces two outputs. One is a gap list. The other is a remediation plan with owners and deadlines, so each piece of follow-up work has someone responsible and a date.

The plugin's cold-start-interview skill includes this command in the list of capabilities Claude offers to show after setup. The analysis is a draft for attorney review, as all of the plugin's outputs are.